After a ticket-resale marketplace scaled its listing-description workers from one Kubernetes node to several, only the pods on the original node received SPIRE identities. An engineer started scripting a separate registration for every node.

These workers reach the Claude API through Workload Identity Federation, which depends on a SPIRE registration entry mapping each workload's selectors to its SPIFFE ID, or identity URI. The existing entry had a `parentID` such as `spiffe://prod.example.com/spire/agent/k8s_psat/prod-cluster/NODE_UID`. That value is one node's auto-generated agent ID, which explains why the entry covered that node alone.

For cluster-wide registration, the engineer parents the entry to a SPIRE node alias, the mechanism for mapping workloads to multiple nodes. The entry then matches workloads on every node. The SPIRE Kubernetes quickstart registers workloads the same way.